**`--cloud` prints "Cloud sessions aren't available:" plus a reason. How do I read it?**

That opening means Claude Code asked for your organization's cloud-session policy and the request failed. You see it when you start, resume, or message a cloud session from your shell with a flag such as `--cloud` or `--teleport`.

The text after the colon names what failed. Possible causes include a proxy that refused the request with HTTP 403, a server error, and credentials the API didn't accept. Act on the stated cause, for example by checking your proxy or unsetting the credential the message names, then run the command again.

This wording arrived in v2.1.296. Earlier versions printed `Couldn't verify your organization's policy for cloud sessions` for these failures.